**Q: Why would Claude Code refuse to run the `!` shell command in my skill and complain about characters in it?**

The command probably contains raw control characters. Claude Code 2.1.290 changed skills and custom commands so that they refuse a `!` shell command containing raw control characters other than tab and newline. Those two remain allowed, so a command with tabs or line breaks isn't rejected on that account. When the refusal happens, the message shows where the offending characters are, which tells you what part of the command to fix. The rule covers `!` shell commands in custom commands just as it covers those in skills.